Nobody could log in on Monday. Ingrid had asked Claude Code to refactor her staffing app's authentication while it worked hands-off, the new code was broken, and the automatic review had raised no objection. She assumed that the review had failed.

It had done what it is designed to do. In Claude Code's Auto permission mode, a separate classifier model reviews most actions before they execute, and it checks intent, not correctness. It watches for moves that escalate beyond the request and won't catch whether the code actually works. When Claude is asked to refactor authentication and writes broken authentication, the classifier waves it through, because broken isn't dangerous. Ingrid's remedy is to pair auto mode with a stop hook that runs her tests, which confirms that the code runs once Claude finishes.